QuickDesign's Phase 2 paid-generation MCP tools, such as `quickdesign_image_generate`, `_video_generate` and `_ad_creator_generate`, are deferred until the OAuth path is stable. Until then, anything that hits user credits is currently CLI-only, meaning it runs through the local `quickdesign` binary. The quickdesign skill tells Claude not to promise these tools to users on the web through MCP yet.